# Code Review: Message History in an MCP Sampling Tool Loop

The change under review is an MCP (Model Context Protocol) server that uses sampling with tools, as designed in the proposal SEP-1577 (created 2025-09-30). In that design the server runs the loop: a sampling response may contain tool calls, the server executes the tools, and it sends another `sampling/createMessage` request carrying the results. The comments apply the SEP as accepted; later protocol changes are in the current MCP specification.

Here is an outline (not wire format) of the `messages` that the server builds for its second request:

```text
user:      text
assistant: ToolUseContent (id: A), ToolUseContent (id: B)
user:      ToolResultContent (tool_result_id: A), text "Please summarize."
```

**Comment 1: call B has no answer.** `CreateMessageRequest.messages` MUST pair every assistant `ToolUseContent` with a user `ToolResultContent` that refers to the same id. The rule comes from the Claude API implementation, in which parallel tool calls all need their responses in one go.

**Comment 2: the last message mixes content types.** A `SamplingMessage` that has tool result blocks MUST NOT hold any other type of content, so the text block has to come out.

**Comment 3: handle both content shapes.** The two parallel calls arrive as an array. SEP-1577 lets `CreateMessageResult.content` be one block or an array of blocks, a backwards-incompatible change that parallel tool calls require. `SamplingMessage.content` accepts both shapes as well, which makes the loop more natural to write: both results fit in one user message.

Corrected outline:

```text
user:      text
assistant: ToolUseContent (id: A), ToolUseContent (id: B)
user:      ToolResultContent (tool_result_id: A), ToolResultContent (tool_result_id: B)
```